**Matching a record back to your own database**

Aisha maintains a property-management portal that uses the Claude API. Each tenant has a row key in her database, and she wants that key stored on the record she registers so she can match the two later.

She puts it in `external_user_details.reference_id` when calling `POST /v1/user_profiles`. This optional field is the platform's own reference for the entity, for example the key of the end-user's row in the platform's database, and it holds 1 to 255 characters.

```json
{ "external_user_details": { "reference_id": "tenant_20917" } }
```

Anthropic does not interpret the value and does not enforce that it is unique, so Aisha cannot count on it to prevent duplicates and must guard against them herself. The legacy `user-profiles-2026-03-24` and `user-profiles-2026-08-18` beta headers do not accept `external_user_details` and take the top-level `external_id` instead.